Keeping one matter's files apart from another's is handled by a setting in Anthropic's corporate-legal plugin (`claude-for-legal` repository): reading across matters is barred unless `Cross-matter context` is `on`. With `## Matter workspaces` enabled in the practice-level `CLAUDE.md`, context and overrides come from the active matter's `matter.md`, and outputs go to that matter's folder. When no matter is active, the user is asked to run `/corporate-legal:matter-workspace switch <slug>` or say `practice-level`. In-house users have workspaces disabled by default and work from practice-level context. The `ai-tool-handoff` skill gives Claude these instructions under its matter context heading.